A backend developer wants a reminder when something that looks like a key is written into an environment or credentials file. A check on the filename alone would fire too often, and so would a check on the word alone. He needs both to be true at once.

An advanced rule in the hookify plugin, from Anthropic's claude-plugins-official repository, uses a `conditions` list. Each entry has a `field` (what to inspect), an `operator` (how to compare) and a `pattern`. All conditions must match for the rule to trigger. He saves this as `.claude/hookify.sensitive-files.local.md`:

```markdown
---
name: warn-sensitive-files
enabled: true
event: file
action: warn
conditions:
  - field: file_path
    operator: regex_match
    pattern: \.env$|credentials|secrets
  - field: new_text
    operator: contains
    pattern: KEY
---

🔐 **Sensitive file edit detected!**
```

The warning appears only when the path matches and the new content contains `KEY`.